Lena is a backend engineer starting a new C++ file for a Zoom session recorder on Linux. The library is unpacked and the editor is empty, and she needs to know what belongs at the top of the file before she writes any calls.

The C++ quick start in the Zoom plugin's video-sdk/linux skill, written for the Zoom Video SDK for Linux, opens with three headers and one macro. The headers are `zoom_video_sdk_api.h`, `zoom_video_sdk_interface.h` and `zoom_video_sdk_delegate_interface.h`. The macro, placed right after them, is `USING_ZOOM_VIDEO_SDK_NAMESPACE`:

```cpp
#include "zoom_video_sdk_api.h"
#include "zoom_video_sdk_interface.h"
#include "zoom_video_sdk_delegate_interface.h"

USING_ZOOM_VIDEO_SDK_NAMESPACE

// 1. Create SDK
IZoomVideoSDK* sdk = CreateZoomVideoSDKObj();
```

The macro stands on its own line with no semicolon. After this opening, the quick start goes on to initialize the SDK, add a delegate with `addListener`, and join a session. Lena copies the three includes and the macro line into her file.